**Can Claude actually approve pull requests, or does it just leave review comments?**

It can approve them, within limits that your team sets. Anthropic introduced Claude Ship, with which Claude can review pull requests, fix them, and approve the ones that a team's policy allows. Approval is conditional: the team's policy determines which pull requests Claude may sign off on.

That makes three distinct jobs in Claude Ship. Claude reviews the change, Claude fixes it, and Claude approves it when the policy permits. Anthropic's announcement summed up the intended workflow for developers in one line: "Open a pull request and get back to building."